A startup founder is wiring investor calls into her company's web app and must decide which layout participants see first. She likes the idea of a gallery of participants, but she has not finished the setup that it depends on.

Her app uses Zoom Meeting SDK Web Client View, the full-page Zoom interface that is initialized with `ZoomMtg.init()`. The zoom-meeting-sdk-web-client-view skill in the partner-built Zoom plugin recommends `defaultView: 'speaker'` during `ZoomMtg.init()` unless the SharedArrayBuffer/gallery-view prerequisites are fully configured. Since hers are not, she adds the option to her initialization:

```javascript
ZoomMtg.init({
  leaveUrl: '/meeting-ended',
  patchJsMedia: true,
  disableCORP: !window.crossOriginIsolated,
  defaultView: 'speaker',
  success: () => {
    console.log('SDK initialized');
  }
});
```

The recommendation is conditional. It holds until those prerequisites are fully configured, and partial configuration does not meet the condition. The skill lists a SharedArrayBuffer Setup resource among its references.